**Runbook: winding down an EFS bucket that Terraform created**

Retiring an Amazon S3 bucket used for Enterprise Frontier Safeguards (EFS) involves three separate jobs: ending Anthropic's access, removing the data, and dealing with Terraform's protections.

*Ending access.* Read "Stop using your bucket" in Anthropic's documentation first. Then remove only the seven IAM roles and their policies, using the values and region of the original apply (add `user_profile_id` if it was passed then):

```bash
AWS_REGION=us-east-1 terraform destroy "-target=aws_iam_role.anthropic" \
  "-target=aws_iam_role.transcripts_and_review" \
  -var "bucket_name=<bucket name>" -var "organization_id=<organization id>" \
  -var "region=us-east-1"
```

This works because the roles and their policies do not carry `prevent_destroy`.

*Removing data.* Waiting will not clear retained data. No lifecycle rule expires current objects under `slab/`, `media/`, `safeguards-data/slab/` or `safeguards-data/media/`; only noncurrent versions there go, after 3 days. Inventory reports under `inventory/` and `safeguards-data/inventory/` do age out at 14 days, with their noncurrent versions following after 3.

To empty the bucket, remove the bucket policy statement `NobodyHardDeletesSlabVersions` first. As long as it is in place, `s3:DeleteObjectVersion` is denied to principal `*` on `slab/*` and `safeguards-data/slab/*`. It leaves `media/` uncovered, and it does not stop lifecycle rules from removing `slab/` versions.

*Terraform's protections.* The key and the bucket are marked `prevent_destroy = true`, and so are the ownership controls, public access block, versioning, encryption, lifecycle configuration, the four inventories and the bucket policy. Terraform rejects a plan that deletes or replaces any of them, but only while their blocks stay in the file. Deleting a block makes the next apply destroy what it described. To keep those resources while no longer managing them with Terraform, first run `terraform state rm` on each.